**Briefing for Team Leads: Workspaces and Team Messaging in Jetpost**

**What it is.** Jetpost is a shared-inbox plugin offered through the Claude marketplace. This briefing covers the parts of its listing that concern teams.

**Organization and access.** Jetpost uses workspaces to organize notes by team. Its permissions let users control who can view, comment or edit. Authorship is also visible, so a user can see whether something was written by that user, by a teammate or by an agent.

**Related tools.** The listing names several tools that refer to workspaces, members, invitations or profiles. They are `create_workspace`, `get_workspace`, `invite_to_workspace`, `join_workspace`, `leave_workspace`, `list_members`, `get_invite_link`, `cancel_invitations` and `get_profile`.

**Reaching the team.** From inside a Claude chat, a user can send a note, an update or a summary. The recipient can be a single teammate or the entire team. The message lands in the recipients' Jetpost inbox and they get notified, while the sender never has to leave the chat.

**Recommended uses.** Jetpost's listing suggests the plugin for recurring communication, namely daily standups, status updates and team announcements. It also recommends it for written records such as meeting notes, project briefs and research write-ups. Client updates are on the list too, along with AI handoffs between Claude, ChatGPT and other assistants.